**Increase requests on a Claude apps gateway**

*The gateway's admin API follows Anthropic's Admin API conventions, so I can use `spend_limit_increase_requests` to handle developers asking for more budget, correct?*

No. The Claude apps gateway doesn't serve Anthropic's `spend_limit_increase_requests` endpoints, even though it mirrors conventions such as USD-cent amounts and the error envelope.

To raise a developer's cap, an admin sends `POST /v1/organizations/spend_limits`, which creates or updates the cap for a `{scope, period}` pair. To tell blocked developers where to ask, set `admin.blocked_message`. The gateway appends that text to its `429` message, and Claude Code displays it, so it can point to your own request page, such as `https://go.example.com/claude-limits`.